**In testing, we interrupted a Claude Managed Agents session while a reviewer was still deciding on a custom tool call. She approved, and our client ran the tool anyway. What did we miss?**

Your client follows the basic sequence: send `user.tool_confirmation`, run the tool, send `user.custom_tool_result`. A client that does only this still runs a call that an interrupt closed during approval. The HTTP status won't warn you, because a confirmation for a closed call still returns 200.

The difference shows on the event stream. The server echoes your `allow` there, but a closed call's confirmation gets no echo. For a client that real users depend on, run the tool only once that echo arrives. The echo can wait for the turn's earlier calls, so answer those without waiting for it.